**Two of my categories sound almost the same, like billing questions versus billing complaints. How does the Claude Cookbook classifier tell those apart?**

It spells out what belongs in each one. The Claude Cookbook guide "Classification with Claude" (published May 19, 2024) defines every one of its 10 insurance ticket categories with a short list of the questions, requests, complaints or inquiries that it covers. For example:

- **Billing Inquiries** covers questions about invoices, charges, fees and premiums, along with requests to clarify billing statements.
- **Billing Disputes** covers complaints about unexpected or incorrect charges, and requests for refunds or premium adjustments.
- **General Inquiries** includes tickets that don't fit neatly into other categories.

These class definitions are one part of the guide's prompt template, next to the user query and retrieved examples.